**Can Claude in Slack be rebranded or hosted elsewhere?**

A team that wants its Slack assistant to carry a custom name, @-handle, or avatar can't get that from the Claude app, since all three are fixed and a workspace has no rename setting. Running the assistant through a third-party deployment isn't possible either. Anthropic's own first-party service is the only place that runs this product, Claude Tag.